**What exactly do the two timestamps on a Claude Academy enrollment mean? Some of our people started on Skilljar, if that matters.**

It matters for `created_at`. In an enrollment from the Admin API, that field is the moment the member first enrolled. When the enrollment came from Skilljar, the former course site, it keeps the date from Skilljar.

`updated_at` is whichever of these events happened most recently:

1. Claude Academy recorded the enrollment.
2. The enrollment's status or badge changed.
3. The member moved the enrollment to your organization.

An enrollment with an old `created_at` and a recent `updated_at` might therefore have changed status, gained a badge, been recorded recently, or been moved to your organization. Both timestamps are expressed in UTC.